Git access to the GitHub Enterprise Server (GHES) host from each developer's own machine is the requirement whenever Claude Code clones a GHES-hosted plugin marketplace locally. The clone relies on whatever git credentials the machine already has. That is how installation works in the Claude Code CLI and desktop, and it also holds when an organization on a Team or Enterprise plan has the marketplace entry registered for developers through managed settings, using the `extraKnownMarketplaces` setting.